**Q: My understanding is that Claude Tag instructions from several levels get joined together, and that Terraform lists those levels from the broadest down. Do I have that right?**

You do. On the `anthropic_beta_claude_tag_slack_workspace` resource in the Anthropic Terraform provider, the read-only `sources.instructions` attribute is a list of every settings level that contributes text to `instructions`. The broadest level comes first, and the order of the list is the order in which the levels' text is joined. When no level contributes any text, the list is empty.

This differs from entries such as `sources.enabled` and `sources.model`, each of which reports the one settings level that its value comes from.